Client toolsets, meaning the computer use toolset (`computer_toolset_20260801`) and the browser use toolset (`browser_toolset_20260801`), are Messages API tools on Claude Platform. Each is one `tools` entry that declares Anthropic-defined member tools run by your application. They aren't currently available as agent tools in Claude Managed Agents. That product supplies tools in its own ways: a built-in agent toolset, MCP toolsets and custom tools.